**The `Bash` tool and `BashInput`**

`Bash` is a built-in Claude Code tool in the TypeScript Agent SDK. It executes Bash commands and supports an optional timeout and background execution. Its input type is `BashInput`, in which `command` is the single required field. The optional fields are `timeout`, measured in milliseconds, `description`, `run_in_background` and `dangerouslyDisableSandbox`.

```typescript
type BashInput = {
  command: string;
  timeout?: number; // milliseconds
  description?: string;
  run_in_background?: boolean;
  dangerouslyDisableSandbox?: boolean;
};
```